**Self-test: `org:admin` access tokens for a Claude Console organization**

A token with the `org:admin` scope manages the whole organization. Answer each question before reading on.

**1. A deployment pipeline runs on a platform with an identity provider and must manage the organization. Does it sign in with the `ant` CLI?**

No. Its route is Workload Identity Federation, with a federation rule, created by an admin, that grants `org:admin`. The CLI sign-in is for a person at a terminal, and that person needs the admin role.

**2. A developer ran `go install github.com/anthropics/anthropic-cli/v2/cmd/ant@latest`, but the shell can't find `ant`. What should they check?**

The binary goes to `$(go env GOPATH)/bin`. If that directory is missing from `PATH`, add it:

```bash
export PATH="$PATH:$(go env GOPATH)/bin"
```

This method also requires Go 1.26.11 or later.

**3. `ant auth login --profile admin --admin` fails with `This organization doesn't allow signing in without an API key`. What changes, and what is given up?**

Rerun the sign-in commands with a different flag on the login:

```bash
ant auth login --profile admin --scope "org:admin"
```

The token that results can manage the organization, but calling Claude with it isn't possible.

**4. Two admins finish their work. One had `default` active beforehand, and the other has no profile besides `admin`. What does each run?**

The first returns to the earlier profile with `ant profile activate default`. The second runs `ant auth logout --all`, so that the admin profile doesn't stay active. That command revokes the tokens on the server and removes every profile and credential.